A site coordinator preparing for a device trial wants to know whether the protocol will say who may receive the device, how the procedure runs, and what training her team needs. For devices, Section 6.1 as specified in Step 3 of the clinical-trial-protocol skill (anthropics/healthcare repository) includes all three. It states the intended use and then summarizes the Instructions for Use (IFU) in five parts: patient selection (indications, contraindications, warnings and precautions), pre-procedure requirements, procedure steps, post-procedure care, and device settings/parameters. Pre-procedure requirements include patient preparation, equipment setup and sterility, and post-procedure care includes monitoring and the follow-up schedule for device checks. A separate part on device-specific training covers investigator training, site staff training, certification requirements, and proctoring if applicable. The coordinator's question about her team is answered in that training part.